**Decision Guide: Matching a Task to the Sourcegraph Plugin for Claude Code**

The Sourcegraph plugin for Claude Code has twelve integrated tools covering search, code navigation and analysis. A user can work with the plugin through slash commands or through plain-language prompts. This guide pairs the five uses named in the plugin's marketplace listing with a starting point where the listing offers a fitting command or example.

**Exploring an unfamiliar codebase.** `/sourcegraph:sg-file` suits this job. It fetches a file from any repository, gives a summary, points out the key symbols and proposes related files to look at next.

**Tracing how a symbol is used across repositories.** A plain-language prompt works here. The listing's example asks for a type's definition and every file that refers to it: "Trace where the UserSession type is defined and list every file that references it."

**Investigating an incident through commit history.** Ask about recent changes in ordinary words, as in another of the listing's examples: "Find recent commits that modified database migration files across all backend repos."

**Assessing the impact of a refactor before making changes.** Find out what still relies on the code in question. The listing offers this prompt: "Search for all uses of the deprecated handleAuth function and show me which repos still depend on it."

**Auditing code for security patterns.** The listing names this as a fifth use of the plugin, though none of its example prompts is written for it.